Before a cleanup job changes anything, a developer at a sports statistics site wants it to log which Claude organization it is connected to. So far the name has been a hard-coded string in a config file, which proves nothing about the credential in use.

The organization info endpoint of Claude Platform's Admin API gives the real answer. In the Anthropic Python SDK it is one call:

```python
client = anthropic.Anthropic()

organization = client.organization.retrieve()

print(f"id: {organization.id}")
print(f"name: {organization.name}")
```

The returned object includes the organization's `id` and `name`, ready for the log. No credential appears in the code because the default client takes it from the environment: an Admin API key from `ANTHROPIC_API_KEY`, or an `org:admin` access token from `ANTHROPIC_AUTH_TOKEN`. When both variables are set, the SDK sends the API key.